When Anthropic has verified a developer's identity, that developer's plugins can show the Verified developer tier in the Claude marketplace. One plugin carrying this tier deals with Pact and PactFlow contract testing and is filed in the Engineering, APIs and Code categories. It is listed under the name Swagger Contract Testing.